The Code Review Plugin from Anthropic describes a standard workflow: create the pull request, run a local review that prints to the terminal, make any necessary fixes, optionally post the review as a comment, and merge when ready.

```bash
/code-review

# Optionally post as PR comment
/code-review --comment
```

In CI/CD, the plugin is triggered when a pull request is created or updated, uses `/code-review --comment`, and skips if a review already exists.